While reading an old service's configuration, a contractor finds a credential labelled `UNLEASH-INSTANCEID`, yet the client insists the project uses GitLab for its switches. He wonders why an Unleash name shows up in a GitLab setup.

An explanation appears in the Unleash Feature Flags plugin for Claude Code. The description of its `migrate-gitlab-flags` skill calls GitLab Feature Flags "the Unleash-compatible legacy API authenticated with UNLEASH-INSTANCEID." By that account, the two observations fit together: GitLab's flag API is compatible with Unleash, and `UNLEASH-INSTANCEID` is what authenticates it. The same description labels the API legacy. If the client wants to leave it, `migrate-gitlab-flags` is the skill that migrates a codebase from GitLab Feature Flags to a modern Unleash v8 server.